Matching `status` and `previous_status` values are expected in two kinds of Security posture attestation event: an automatic end and a repeat save of the same value. The Activity Feed of Anthropic's Compliance API gives these the `action` values `lapsed` and `renewed` on `org_security_control_attestation_updated` activities. Code that looks for `attested` after a lapse will miss a save that restores the same value, since the feed labels that save `renewed`.